**Plugin marketplace sources in Claude Desktop on 3P**

Administrators of Claude Desktop on 3P decide which plugin marketplaces appear on the app's Plugins page through the managed-configuration key `allowedPluginMarketplaces`. The key is labeled "Plugin marketplaces", takes an array of objects, and has been available since version 1.17377.1. Each object describes one marketplace, which is either a Git repository or a hosted `marketplace.json` file.

Every entry has a required `source`, and its value decides which other field is required:

| `source` | Name in the in-app configuration window | Required field |
| - | - | - |
| `github` | GitHub | `repo`, in owner/repo form, case-insensitive |
| `git` | Git URL | `url`, the HTTPS Git remote |
| `url` | Marketplace URL | `url`, the direct HTTPS address of a `marketplace.json` |

The two repository sources, `github` and `git`, share a pair of optional fields. `ref` accepts a commit SHA, a branch or a tag. An empty `ref` follows the default branch, although some automatic installs need a full SHA. `path` names the folder holding the marketplace when it is not at the repository root.

A `url` source fixes its content differently. Its `manifestSha256` field holds the SHA-256 of the `marketplace.json` to accept, and the app refuses any other file. A marketplace on a public host needs this field before its plugins can install automatically.

```json
{
  "allowedPluginMarketplaces": [
    { "source": "github", "repo": "example-org/plugins", "path": "marketplace" },
    { "source": "git", "url": "https://git.example.com/tools/plugins.git", "ref": "stable" },
    { "source": "url", "url": "https://plugins.example.com/marketplace.json" }
  ]
}
```

The first entry follows the default branch and reads a subfolder, the second follows a ref named `stable`, and the third fetches a hosted file.